# The Claude Team plan for scientists: an overview

The Claude Team plan for scientists is a discounted form of the Claude Team subscription. Anthropic offers it to academic and non-profit research groups and labs, and only to groups that have been verified. The discount goes to a limited number of groups, the final price is confirmed after verification at sign up, and the plan's terms apply.

A group pays by the seat, and the plan has two seat types. A Standard seat costs $0 per user per month. A Premium seat costs $15 per user per month, or $180 per user per year with annual billing. Both prices are discounted prices, and they hold for 12 months counted from the date of sign-up. A group can have from 1 to 25 seats.

Whichever type it is, each seat carries everything in Claude Team:

- Claude Science, Claude Code, and Claude Cowork
- Central billing and administration
- Single sign-on (SSO)

A graduate student on a free Standard seat therefore gets the same list of products as a colleague on a Premium seat.

Data is handled under the same default as other Team plans. Anthropic does not, by default, train its models on user data from Team and Enterprise plans, and the plan for scientists falls under that rule. The default has an exception: when a user explicitly opts in or submits feedback, those conversations may be used to improve Anthropic's models or products.